The clinical-trial-protocol skill from Anthropic's anthropics/healthcare repository sets minimum contact procedures for a participant who may be lost to follow-up, meaning one who has missed scheduled visits and has not been reached. It calls for at least 3 documented attempts using different methods, spread over at least 2-4 weeks. Each attempt is entered in the study records with four details: its date, its time, the method used and the outcome.